**I'm new to this. A colleague said Claude Code Action doesn't only comment on pull requests but can write code too. True?**

Your colleague is right. With Claude Code Action, Claude can implement simple fixes, carry out refactoring, and even build new features. It also handles two other jobs. As an interactive code assistant, it answers questions about code, architecture and programming. As a reviewer, it analyzes the changes in a pull request (PR) and suggests improvements. The action integrates with GitHub comments and PR reviews, so this work fits into the places where a team already discusses its issues and pull requests.